Entries in a board-game database come from rulebook text: player count, playing time, and minimum age. The developer constrained Claude's replies with a JSON schema, deleted the validation code as redundant, and left a few home-made annotation keywords in the schema for the site's form builder.

Moving to Claude Sonnet 5.6 means revisiting both choices. An app that uses structured outputs or strict tools, the two features that tie output to a schema, still needs code that handles output that fails the schema. The validation step returns, along with a path for entries that don't pass. Nonstandard keywords should also be removed from those schemas, so the form-builder annotations come out of the schema sent to the API. Both steps apply to Messages API code from every starting model, including Claude Sonnet 5.5.